Does a results file need a rewrite before it can become a report? A developer at a moving company asks this about the Claude-based estimate assistant she maintains, because her `results.jsonl` labels each test case `case_id` and she expects the format to demand one exact name.

No rewrite is needed for that key. Hillclimb state schema v2, used in Claude API hillclimb evals, describes what the built-in adapter produces. It is not a list of requirements for the files on disk. The adapter's `adapter.load()` function is forgiving about its input, and in `results.jsonl` it accepts the case id under any of three spellings:

- `case_id`
- `id`
- `prompt_id`

She can keep `case_id` in her harness. The adapter reads the run directory and produces the state that is written to `state.json`, from which the renderer builds `report.html`.